**Q: We run Claude Desktop 3P's built-in browser with the site policy set to `block`. A site has to be in both `builtinBrowserAllowedDomains` and `allowedEgressHosts` before Claude can open it, right?**

That holds only for versions before Claude Desktop 20.12914.0. In 20.12914.0 or later, under `block`, Claude can open every site in `builtinBrowserAllowedDomains`, even one that `allowedEgressHosts` leaves out.

If you relied on the egress list to keep some allowed domains closed, fix that before your devices update. Remove each site that Claude must not open from `builtinBrowserAllowedDomains`, or add it to `builtinBrowserBlockedDomains`:

```json
{
  "builtinBrowserEnabled": true,
  "builtinBrowserDefaultDomainPolicy": "block",
  "builtinBrowserAllowedDomains": ["docs.example.com", "*.wiki.example.com"],
  "builtinBrowserBlockedDomains": ["old.wiki.example.com"]
}
```

In Claude Desktop 19.9903.0 and later, a blocked entry wins even when an allowed entry covers the same site.